Two siblings build an app for their family's bakery with Claude Code. One works in the terminal and the other in VS Code, and both want fewer approval prompts on long tasks. They need the steps for each tool.

What they want is auto mode, the permissions mode Anthropic introduced on March 24, 2026, in which Claude makes permission decisions and a classifier reviews each tool call before it runs. The terminal user enables it with this command:

```
claude --enable-auto-mode
```

She then presses Shift+Tab to cycle to auto mode. Her brother's steps in the VS Code extension differ, and they match the steps on Desktop. He first toggles auto mode on in Settings -> Claude Code, then selects it from the permission mode drop-down in a session. Anthropic recommends using auto mode in isolated environments, since it reduces risk without eliminating it.